Role prompting, which assigns the AI an expert persona in the query, might help in three situations listed in Anthropic's article "Best practices for prompt engineering for 2026" (November 10, 2025): you need consistent tone across many outputs, you're building an application that requires a specific persona, or you want domain expertise framing for complex topics. The article's modern alternative is to be explicit about the perspective you want, which it calls often more effective than assigning a role. Its example is "Analyze this investment portfolio, focusing on risk tolerance and long-term growth potential".